Reviewing a proposed firewall change, a junior systems administrator at a publishing house questions two entries that have nothing to do with Anthropic. She suspects someone pasted them in by mistake and considers striking them. They belong on the allowlist for the Claude for M365 add-in, because the add-in depends on Microsoft's own scripts.

`appsforoffice.microsoft.com` delivers the Microsoft Office.js runtime script, which all Office add-ins require. `ajax.aspnetcdn.com` delivers the Microsoft Ajax JavaScript Library, which Office and Office add-ins use, and Microsoft lists that domain as required for Microsoft 365. Both are always needed, whether the organization signs in with Claude accounts and uses the Anthropic API (1P) or signs in with Microsoft Entra ID and uses an LLM gateway, Amazon Bedrock, Vertex AI, or Microsoft Foundry (3P).